**When does Anthropic run its check on a customer-managed key?**

*My understanding was that Anthropic tests our key only when someone explicitly verifies it. A colleague says that merely looking at the key on claude.ai triggers a test too. Who's right?*

Your colleague is. On Claude Platform and Claude Enterprise, Anthropic checks a customer-managed encryption key (CMEK) whenever any of three things happens: you verify the key, you attach it to a workspace, or you view it on claude.ai. Verification is therefore only one of the triggers. This is useful to know when reading CloudTrail, because each check adds four expected access-denied errors there, and viewing the key on claude.ai is enough to produce a set.